An IT administrator, Grace, supports engineers on mixed Claude Code versions. One engineer reports that `claude remote-control` asks whether to trust a new folder, while another says it never asks and just fails. A third followed the error's advice in their home folder and still got nowhere.

Version differences explain these reports. Before Claude Code v2.1.284, `claude remote-control` never asked whether to trust the directory, even in a terminal. Before v2.1.214, running it in the home directory showed the generic message telling the user to run `claude` there first. That advice can't succeed, because trust for the home directory is never saved.

Grace tells them to run `claude` once in a project directory, accept the workspace trust dialog, and start Remote Control from that project directory rather than from home.